**New roles keep appearing. One broad rule, or exact ARNs?**

*Our AWS account gains IAM roles every month, and only one of them calls the Claude API. Is `role/*` a sensible way to future-proof the federation rule?*

Not in your situation. A federation rule in Workload Identity Federation decides which AWS identities map to an Anthropic service account, and the recommendation is to keep it as narrow as the workload permits. Start from the exact ARN, such as `arn:aws:iam::123456789012:role/inference-worker`, in `subject_prefix`.

A value like `arn:aws:iam::123456789012:role/*` maps multiple IAM roles onto that single service account. Choose it only when you actually want those roles to share the account. With one role calling Claude, you have no sharing to intend, so name that role precisely.